Following Anthropic's customer support agent guide, a freelancer built a demo chatbot for a garden center. The client liked it and asked when it could go live for shoppers. So far the freelancer starts it by hand:

```bash
streamlit run app.py
```

Streamlit is a Python framework, and the guide's examples are Python functions callable within a Streamlit environment, used to test the chatbot in a chat interface. Deploying Claude as a real-time support chatbot requires an API service. The freelancer's next job is to wrap the chatbot code in a simple API wrapper, for example with Flask or FastAPI, so that it becomes an HTTP service that accepts the shopper's input and returns the Assistant response. A user-friendly web interface then goes on top, giving garden center shoppers a place to talk to the Claude-powered agent.